# Three Boundaries Compared

The Early Reachability Audit, part of the attack-surface-analysis skill in the Claude Security plugin for Claude Code, classifies each code path by the boundaries it is reachable before. There are three, and a path reachable before one of them is "early" against it.

| Boundary | What defines it | When a path is early |
|---|---|---|
| Authentication | The point where the peer's identity is established under the program's own model: the first successful credential check, key verification or session validation | Some execution reaches the path before any mechanism has succeeded |
| Interaction | Action by the victim | The code runs on receipt of attacker-controlled input with no victim action (0-click) |
| Protocol state | A transition after which the protocol permits a message type | The implementation processes the message before that transition |

The authentication boundary covers more than the code ahead of a login routine. Pre-authentication code runs from input acceptance to the point where identity is established, so the authentication code falls inside it. One qualifying execution is enough, since the attacker picks which mechanism to engage or engages none.

The interaction boundary separates some kinds of software better than others. In a network daemon every remote path is 0-click, so the boundary does its differentiating work in client and agent software. There, message receipt, auto-decoded media, previews and background sync run parsers without the victim opening anything.

The protocol state boundary concerns order. Transitions of this kind include a version agreed, keys exchanged, a channel opened or a session bound. If the protocol allows a message type only after one of these and the implementation handles it earlier, the path is early against protocol state.